Claude's security and compliance integration program started at 28 integrations when Anthropic announced it on May 21, 2026. An update later added to that announcement reported that the program had expanded to over 100 security and compliance partner integrations. For the full list of partners, the update pointed readers to the Help Center.